The `morning-plant-pulse` skill in the Claude for Manufacturing plugin has a rule for finding two artifacts that both carry the exact dashboard title "<Site>: Operations Command Center". Claude does not ask which to use. It takes the one at the stored URL, or else the most recently updated one, and it names both.